A `cache_control` field has to be present before the Claude Messages API caches anything. It takes one of two forms: the top-level field for automatic caching, or an explicit breakpoint. The Python SDK call below uses the automatic form:

```python
client = anthropic.Anthropic()

response = client.messages.create(
    model="claude-opus-5-6",
    max_tokens=1024,
    cache_control={"type": "ephemeral"},
    messages=[{"role": "user", "content": "Review process() in utils.py."}],
)
```

When neither form is sent, every request pays the regular input token price for the full conversation. A mid-conversation system message (`role: "system"` in `messages`) then has no cached prefix to preserve. A prompt this short is below the minimum cacheable length.